**Executable code in Agent Skills**

Agent Skills run in a code execution environment, where Claude can read files, run bash commands and execute code. A Skill that bundles scripts or relies on libraries takes on three kinds of responsibility.

The first concerns the environment. An author cannot take for granted that a package is present. The instruction "Use the pdf library to process the file" presumes an installation and does not say which package is meant. An explicit version reads as follows:

````markdown
Install required package: `pip install pypdf`

Then use it:
```python
from pypdf import PdfReader
reader = PdfReader("file.pdf")
```
````

Before the Skill is shared, each required package should appear in the instructions and be verified as available. Verification matters because platforms differ: claude.ai can install packages from npm and PyPI, whereas the Claude API has no network access and no runtime package installation. Paths belong to the same pre-sharing check. They are written with forward slashes, as in `scripts/fill_form.py`, and never in Windows style.

The second responsibility concerns the scripts themselves. A good script solves its problem instead of deferring it to Claude. Its error handling is explicit and helpful, and its documentation is clear. It also contains no "voodoo constants", meaning values that appear without justification. Every value in the script has a reason behind it.

The third concerns checking results. Critical operations get a validation or verification step, and quality-critical tasks get a feedback loop. A Skill that updates 50 PDF form fields, for instance, can have Claude write the planned changes to an intermediate `changes.json` file and validate that file with a script before any change is applied.